The Zoom Chatbot API sends messages under a bot identity. In the Zoom plugin's `build-zoom-team-chat-app` skill, from Anthropic's `knowledge-work-plugins` repository, its getting-started checklist has eight items:

1. Read the API Selection Guide.
2. Complete Environment Setup.
3. Obtain credentials (Client ID, Client Secret, Bot JID, Secret Token, Account ID).
4. Enable Team Chat in Features.
5. Configure the Bot Endpoint URL and Slash Command.
6. Set up ngrok for local testing.
7. Implement a webhook handler.
8. Send a first chatbot message.